In a deployment update, `agent` (written `Agent` in C# and Go) is the field that moves a Claude Managed Agents (beta) scheduled deployment to its agent's latest version. Passing the same agent ID again is enough. The step is needed because a deployment runs one agent version and holds on to it when the agent changes. After fixing an agent for a retiring or retired model, make this update, then unpause the deployment if it is paused. In Python:

```python
client.beta.deployments.update(deployment.id, agent="agent_01ghi789")
client.beta.deployments.unpause(deployment.id)
```